# Worked example: a request to update the plant's SharePoint page

Suppose a plant runs the Claude for Manufacturing plugin and also keeps its own command-center page in SharePoint. After a nightly Operations run, a user asks for the morning numbers to be put on that SharePoint page. The plugin's command-center guidance (`shared/command-center.md` in `anthropics/claude-plugins-official`) settles how a skill should respond.

**Step 1: hand over the content.** The plugin does not write to a plant's command-center page, whether it is kept in SharePoint or in a BI tool. The skill supplies the page content, and the user pastes it in. This follows the guidance's general rule for actions the plugin never performs: give the ready-to-use text and say plainly that the user acts. The skill must not offer to do it "once X is confirmed", because that promises a capability that does not exist.

**Step 2: report the plugin's own dashboard accurately.** The nightly run may have published the Operations live dashboard. Live dashboards, defined in `live-dashboard.md`, are pages the plugin keeps in the user's Claude account. They stand alongside the plant's SharePoint or BI dashboard, and they never write into it. A skill may say "updated" about a live dashboard only when the publish call returned a URL in that same run, and a successful publish leaves the SharePoint page as it was.

**Step 3: route any wish for direct writes.** The user might reply that the plant really does want the plugin to write into its dashboard. According to the guidance, that becomes a `custom-connector` conversation with an approval gate on the write. It is "not an assumption a skill makes on its own."